Looking at stripped-down applications for a bookkeeper, the owner of a print shop notices something odd. Names, addresses and schools are gone, yet every past company is still listed. She wonders whether that was a mistake.

It is deliberate. The hiring-screener skill in Anthropic's small-business plugin runs an anonymization pass, removing identifying details before scoring, and employers are on its keep list. The skill's fair-screening reference admits that employer names carry some signal. It keeps them visible anyway because "a resume without the companies is unreadable, and the work described is the whole point."

Seeing the company does not make it scoreable. The reference says the judgment is about the work done there, not the brand, and it lists employer prestige among the off-limits signals. Claude reads the employer as part of the work history and scores the responsibilities described beneath it.